**Model Garden lists Claude. Is that the offering Anthropic operates, and must anything be switched on first?**

The Claude models in Model Garden are Claude Models on Google Cloud (Google managed), which Google operates as part of Agent Platform. To use them, enable the Agent Platform API on your project. Its service name is:

```
aiplatform.googleapis.com
```

The offering that Anthropic operates, Claude Models on Google Cloud (Anthropic managed), appears in the Google Cloud console as the option labeled **Anthropic managed**. It has its own account setup steps, which cover the services to enable on the project. If you want the Claude API as Anthropic operates it, look for that label and not for the Model Garden listing.